**Pull request: rebuild the pending-call list from full thread history**

*Component: our client for Claude Managed Agents (beta) sessions with async tools.*

**Problem**

After a dropped connection, the client resumed each thread from a saved cursor, the last event it had read. Events don't always become readable in sequence: one can appear after an event that follows it. The cursor could therefore skip a call that needed our answer.

**Changes**

1. *Cursor removed.* On reconnect we list the session's threads and read each thread's events from the start.
2. *Candidates collected once.* We gather custom tool calls and any call whose `evaluated_permission` is `ask` (`evaluatedPermission` in Java and PHP, `EvaluatedPermission` in C# and Go). The primary thread repeats its subagents' calls, so we keep one entry per call.
3. *Four filters added.* A candidate is dropped when:
   - the thread that made it holds its result;
   - it is a built-in or MCP call and that thread holds its confirmation;
   - its thread is `terminated`, which means no further input is accepted;
   - its thread is idle and that thread's latest `session.thread_status_idle` event has `retries_exhausted`.
4. *Started-calls record consulted.* Whatever survives the filters is compared with our own record of calls we began. A recorded call isn't launched again. If the work is still running, we send the result when it arrives. If the work was lost, we send an error result that says the outcome is unknown.
5. *Remainder answered.* Calls that are left get an answer from the client.

**For reviewers**

The first two filters look at the thread that made the call. For a subagent's call, that is the subagent's thread, even though the primary thread lists the call as well.